To learn where an MCP server publishes its protected resource metadata, a client first makes its request with no access token and inspects the response. A 401 Unauthorized carrying a WWW-Authenticate header with a `resource_metadata` parameter gives the answer directly, and the client issues a GET to the URL in that parameter. This header-first path is the opening of the flow described in Model Context Protocol proposal SEP-985, dated 2025-07-16. That proposal is a finalized historical record; later changes are in the current MCP specification.